**Turning a Claude conversation topic into an ongoing coaching plan**

A single click is enough to take a topic raised in a Claude conversation and begin an ongoing coaching plan on it. The plan that starts is a Cloverleaf coaching plan, and the feature is available to users who have connected a Cloverleaf account with completed assessments. It is provided by the Cloverleaf integration in the Claude marketplace.